Reasoning, tool use, coding, and knowledge work are the four areas in which Anthropic reported that a newer Sonnet model had improved on Claude Sonnet 4.6. Anthropic described the size of the improvement as substantial in its changelog on claude.com. The newer model credited with these gains is Claude Sonnet 5, whose model ID is `claude-sonnet-5`.